**`retrieve_metadata` and `delete` in the Python SDK**

`client.files.retrieve_metadata(file_id)` and `client.files.delete(file_id)` are Python SDK methods of the Claude Files API that each act on a single file. The first returns information about that file. The second deletes it from your workspace. Both take the file's ID, such as the `id` in an upload response.

```python
import anthropic

client = anthropic.Anthropic()
file_id = "file_011CNha8iCJcU1wXNR6q4V8w"

file = client.files.retrieve_metadata(file_id)
print(file)

client.files.delete(file_id)
```